Before connecting AWS code to the Claude API with AWS-signed identity tokens, a developer should confirm that the Lambda function, EC2 instance, ECS task, or EKS pod has an attached IAM role and can use either an AWS SDK or the `aws` CLI. On the Anthropic side, the developer must be allowed to create federation rules, federation issuers, and service accounts for the organization in the Claude Console. These are the requirements for setting up Workload Identity Federation (WIF) with AWS.